**Questions and answers on Anthropic's guide "Scaling agentic coding across your organization"**

*Does the guide treat Claude Code as only a code generator?*
No. Chapter 7, "Beyond the obvious: innovative agentic coding applications," said that organizations like Brex and Rakuten were discovering that Claude Code's capabilities extend far beyond basic code generation, reaching into what Anthropic calls transformative business processes.

*How current is the advice?*
A note in the guide says it reflects insights as of August 2025. The same note warns that agentic coding evolves rapidly and that best practices are still emerging.

*What does the guide mean by a regulatory compliance agent?*
It means a specialized agent that understands specific regulatory requirements. GDPR, SOX and HIPAA are the ones named. As described, the agent audits codebases for compliance issues on a continuous basis and automatically implements the controls and documentation that are required.

*Where should an organization begin?*
The guide advises starting small, with a pilot group. Building internal expertise comes next, followed by creating the infrastructure for success.

*When does wider adoption happen, and how?*
Scaling is the last stage in the guide's sequence, and it is meant to be deliberate. Two means of driving adoption are named for that stage: hackathons and internal champions.